**`CLAUDE_CODE_SESSION_ID`**

`CLAUDE_CODE_SESSION_ID` holds the current session ID, and Claude Code sets it automatically. It appears in Bash and PowerShell tool subprocesses, hook command subprocesses, and stdio MCP server subprocesses. For Bash, PowerShell, and hooks, its value matches the `session_id` field in the hook JSON input and is updated on `/clear`; an MCP server subprocess instead retains the ID it was spawned with. Use it to correlate scripts and external tools with the session that launched them.

```bash
echo $CLAUDE_CODE_SESSION_ID
```